Counsel must review every response to a subpoena or other legal process, and a template serves only as a place to begin. Identified privilege issues, the involvement of third-party data, cross-border production issues and an unreasonable timeline are additional grounds for escalation. These rules govern the `subpoena` inquiry type of the legal-response skill, the templated-reply command `/legal-response` in Anthropic's Legal Productivity Plugin.